**Q: A colleague told me a Pigment Frame is a custom-coded visual and that the Pigment plugin for Claude can help fix one that's broken. True?**

Your colleague is right on both points. A Pigment Frame is a full-page, custom-coded visualisation that reads Pigment data, and it is made with JavaScript, canvas or inline SVG. The Pigment plugin in the Claude marketplace includes a skill for Frames called building-pigment-frames. Despite the word "building" in its name, the skill's description says to use it whenever you are building, updating or troubleshooting a Pigment Frame. Fixing a broken Frame counts as troubleshooting, so building-pigment-frames applies there just as it does to creating a new Frame or changing an existing one.